The warning "ended on an API error and scored 0 without grading", printed to stderr by Claude Code's `claude plugin eval`, counts no-plugin baseline runs along with runs that load the plugin. Baseline runs are the ones that execute a case without the plugin, for comparison. Their scores never decide whether a case passes. As a result, every case in the suite can pass while the command still fails with a non-zero exit.